Orders at a flower-delivery company spike before every holiday, and its card-message writer runs on Claude Opus 4.8 under a capacity commitment the company made for that traffic. An engineer drafting the move to Claude Fable 5.2 assumes the commitment will carry over once the model ID changes.

The commitment is Priority Tier, and support for it differs by model. Claude Opus 4.8 supports Priority Tier. Claude Fable 5.2 doesn't support it, so requests to `claude-fable-5-2` can't count on it.

An organization with a Priority Tier commitment has to plan capacity separately when it migrates from Claude Opus 4.8 to Claude Fable 5.2. For the florist, the migration plan needs its own line for holiday capacity, settled before the switch. The company should also check its rate limits for Claude Fable 5.2 before moving production traffic.